Blocking reads across the root of a Linux filesystem leaves three directories untouched: `/proc`, `/dev` and `/sys`. Every other directory in `/` is denied when Anthropic Sandbox Runtime (srt) is configured with `denyRead: ["/"]`. Top-level symlinks need no separate mount. On a usr-merged system, where `/bin` and `/lib` are such links, their targets are already denied along with the directory containing them.